Returning early with "not refused" as soon as the details are empty is a bug in a Claude Managed Agents handler. Ordinary turns always leave the refusal details `null` on the `session.status_idle` event, but some turns that a safety classifier stopped do the same, and `stop_reason.type` has to be read to catch those. The nullable field is `stop_details`. In this Python sketch for the beta feature (Claude API and Claude Platform on AWS), `event` is the event parsed as a dictionary:

```python
details = event.get("stop_details")
refused = details is not None and details.get("type") == "refusal"
if not refused:
    refused = (event.get("stop_reason") or {}).get("type") == "refusal"
```